A top-level array cannot serve as a tool's input schema, because tool inputs need an object with properties. That restriction limits the workaround of forcing a single tool call to get structured output from Model Context Protocol (MCP) sampling, where servers ask clients for model output. SEP-1577, created on 2025-09-30, suggested direct JSON schema support as later work beyond its scope, illustrated by a `format` parameter on `sampling/createMessage`:

```typescript
format: {
  type: "json_schema",
  "schema": {
    "type": "array",
    "minItems": 5,
    "maxItems": 100
  }
}
```